**Q: Which eval framework am I supposed to install for Claude apps? I assumed one was mandatory.**

None is required. The runner, meaning the piece that executes your app against each test input, is usually a plain Python script. It can also be a CLI, a pytest suite, or anything else that suits your stack. `/claude-api build-eval` is designed not to impose a framework: it reads how your codebase is already structured and fits the eval into that structure. A project organized around command-line tools could get its eval as a CLI, for example, and a project with an established pytest setup could get it as a test suite. Whatever the form, the eval still needs input examples, a way to run the app on each, and a way to grade each output.